If Claude Code's PR Steward has quit taking on additional pull requests in one repository, that repository may have reached its monthly spend limit. Two things clear the block: raising the limit in the repository's **Edit** dialog, or the reset of the month's spend. Where PR Steward had paused on a pull request, it then resumes when the next push or comment arrives. Some activity can carry on in the meantime, because this limit doesn't hold back work paid for with promotional credits.